**Does a Claude Managed Agents session get linked files back after URL access is restored?**

*Our admin switched off **Allow images and PDFs by URL** in the Claude Console, then turned it on again. I sent my PDF link before any of that, so the agent should still have it, shouldn't it?*

Not if the file was dropped. With that setting off, the agent in a Claude Managed Agents session carries on without any image or PDF that has a `url` source, and this includes files sent before the admin turned the setting off. Enabling it again does not return a dropped file to the agent, so send your PDF again in a new message. Files supplied as base64 data or by a Files API `file_id` keep working while the setting is off.